# Worked example: picking up a teammate's analysis in Claude Science

Priya and Tomás belong to the same Team plan organization, which doesn't have HIPAA compliance enabled. That matters, because building on a shared Claude Science chat is available on Team and Enterprise plans only when HIPAA compliance is not enabled. Priya has shared a chat in which she attached a data file and had Claude produce several figures.

Tomás opens the shared chat on a computer. He has two ways to begin a chat of his own.

To carry the whole analysis forward, he selects **Continue in your own chat** at the bottom and tells Claude the next step.

To ask about one result instead, he opens a figure or table, clicks the part that interests him, and sends a comment. That comment goes to Claude in his new chat.

Whichever route he takes, his chat holds a copy of the shared messages and files, and the data file that Priya attached is part of that copy. Priya's own chat stays exactly as it was.

From Priya's side, this means that an attached file should be regarded as shared with teammates once the chat is shared with them. A result's **Details** can show Tomás more as well: the names of the result's data files and the code that Claude ran in the chat. If Priya had typed a key or password into it, he could see that too.